A Claude Enterprise organization can ask the Claude API for the Plugins in one person's personal plugin marketplaces, and the request may name someone who has already been removed as a member. The person is identified by a `user_`-prefixed ID such as `user_01WxYzAbCdEfGhJkMnPqRsTu`. On List Plugins (`GET /v1/organizations/plugins`), that ID is the value of the `owner_user_id` query parameter. HIPAA readiness rules out the Plugins API when enabled, and Claude Platform (Claude Console) organizations do not have it.